**Q: A customer of my Subbly shop moved house and I also owe her some store credit. Is it true that the Subbly plugin for Claude can handle both of those?**

Yes. Both tasks belong to `subbly-customers-and-orders`, a component of the Subbly Ecommerce Toolkit plugin in the Claude marketplace that looks up and manages Subbly customers, orders and billing. It can find a customer and edit their saved addresses, and it can give store credit or remove it. The other customer information it lists as editable is the customer's details, tags, consent, notes, pickup contacts and payment methods.